# How to migrate many files with a Claude Code shell loop

The command `claude -p "prompt"` runs Claude Code once and exits. That behavior is what lets it work in CI jobs, git hooks and shell loops such as this one.

**1. List the targets.** Put the paths of the files to migrate in `files.txt`.

**2. Provide credentials.** The loop uses `--bare`, which skips your hooks, skills, MCP servers and `CLAUDE.md` files from both the repo and your home directory. Bare mode does not use your claude.ai login. Set `ANTHROPIC_API_KEY`, pass an `apiKeyHelper` in the `--settings` file, or use your cloud provider's credentials.

**3. Write the loop.**

```bash
for file in $(cat files.txt); do
  claude --bare -p "Migrate $file to the new logger API and commit. Reply OK or FAIL." \
    --allowedTools "Read,Edit,Bash(git add *),Bash(git commit *)" \
    --permission-mode dontAsk \
    --max-turns 20
done
```

Two flags settle permissions in advance. `--allowedTools` pre-approves the tools that each run needs: reading, editing, `git add` and `git commit`. `--permission-mode dontAsk` refuses most other calls that would have prompted for permission.

**4. Start small.** Run the loop on three files first. See what goes wrong, fix the prompt, and only then process the rest of the list.

**5. Read the outcomes.** A run that finishes replies `OK` or `FAIL`, as the prompt requests. A run that reaches the 20-turn limit gives neither reply and exits with an error.